Claude Haiku 5.5 is the sole Haiku model in the compaction and preserved thinking beta, which lets thinking blocks stay valid in turns following an API-written summary. Like Claude Opus 5.5 and Claude Sonnet 5.5, it is supported through the Messages API on every listed platform: the Claude API, Claude Models on Google Cloud (Google managed), Microsoft Foundry (hosted on Anthropic or on Azure), Amazon Bedrock, and Claude Platform on AWS.